**Our company runs on Microsoft Teams rather than Slack. I heard Claude Tag already works there too. Is that right?**

Not yet, according to Anthropic's Claude Tag product page, which lists Microsoft Teams support as "Coming soon." Claude Tag is the product that lets people tag @Claude in a workplace conversation, and the page describes it as available in Slack for Claude Enterprise and Team customers. The planned Teams version is described in similar terms: users will tag @Claude in Teams, where it will read the conversation, understand context and respond in real time.